Components are what a Claude Code plugin adds to Claude Code. Four of the types are:

* **Skills**: `SKILL.md` instructions that Claude loads when relevant and that you can also run as a command.
* **Agents**: subagent definitions that Claude can delegate to.
* **Hooks**: commands Claude Code runs at points in its lifecycle, such as after every edit.
* **MCP servers**: tool servers Claude Code connects to while the plugin is enabled.

A plugin can hold other component types too.